**Q: New to Claude Code. After running `claude install`, do I have to edit my `PATH` by hand before the `claude` command works?**

No, starting with Claude Code 2.1.361 (January 6, 2027). That version changed `claude install` on Linux, Windows and macOS to add `~/.local/share/claude/bin` to `PATH`, the list of folders where your system looks for commands. The result is that `claude` works when you open a new terminal.

If you manage `PATH` yourself and don't want the installer to change it, opt out by setting the environment variable `CLAUDE_CODE_INSTALL_SKIP_PATH=1`. In a Linux or macOS shell, that looks like this:

```bash
CLAUDE_CODE_INSTALL_SKIP_PATH=1 claude install
```